After a reorganization at an architecture firm, Ingrid has to tidy up Zoom Team Chat. She needs to see which conversation rooms are grouped under a studio's common area and then relocate some of them with code.

Those rooms are channels, and the area is a shared space. The Zoom Team Chat API handles both tasks on a single path, as the Team Chat reference in the partner-built Zoom plugin for Claude shows:

```
GET   /chat/spaces/{spaceId}/channels
PATCH /chat/spaces/{spaceId}/channels
```

`GET` lists a shared space's channels, and its operation ID is `listSharedSpaceChannels`. `PATCH` on the same path moves shared space channels. Its operation ID is `updateSharedSpaceChannels`, which uses the word "update" although the summary reads "Move shared space channels". Searching operation IDs for "move" would therefore miss it.